# Questions and answers: delivering connectors in Claude for Government

**Our agency wants Claude to use an internal ticketing tool. Which feature does that?**
A connector. It links Claude to an outside service, either the agency's own or a vendor's, that runs a Model Context Protocol (MCP) server. An MCP server publishes tools in a standard way so that Claude can call them. An internal search service is another typical case.

**Who sets it up, and how many times?**
Tenant administrators and organization owners do. The server is added a single time, and Claude for Government handles delivery to Claude Desktop and whichever other Claude products were selected.

**What decides which people get it?**
The level being edited when the connector is added. Editing the tenant's settings reaches everyone in the tenant, editing an organization's reaches everyone in that organization, and editing a directory group's targets that group's members.

**Does it appear in every Claude product?**
No. At any level, delivery is limited to the products the administrator selects, and the connector arrives with the tool policy the administrator set, which governs the tools available to members.

**Can an organization owner delete a connector that came from the tenant?**
Removal is not available for a connector inherited from a level above. The owner can, however, keep it from reaching the organization's members: add a connector with the same name and leave every product unselected under **Apply to**.

**Is that workaround always available?**
It is not. It works only when no level above has locked the **Connectors** card.